# Decision guide: changing session limits in Claude for Government

Two settings on the Claude for Government Config page limit member sessions: **Session idle timeout** and **Maximum session length**. Before editing either, decide whether people who are signed in right now must be affected.

**You want idle sessions to end sooner.** Shorten **Session idle timeout**. Anyone signing in afterward gets the shorter value immediately. Members with an existing session move to it within the timeout period that session already had, so a cut from 30 minutes to 15 reaches them within 30 minutes.

**You want to cap sessions, or cap them more tightly.** Set **Maximum session length** for the first time, or lower it. Signed-in members are included, and the change takes up to one idle timeout period to reach them.

**You want to allow longer sessions.** Raise or remove **Maximum session length**, knowing that only new sign-ins benefit.

**You are a tenant administrator unsure of the effect.** Change the value on the tenant Config page and select **Preview impact** before saving. It compares each organization's current value with the one it would get. Settings whose values are hidden for security reasons, such as those able to hold authorization tokens, cannot be previewed.

**You want to withdraw your level's value.** Expand the setting, select **Reset to default**, and save. Your level then inherits what the level above provides. The reset does not touch values set at other levels, and those stay in effect after yours is gone.